Default permission policies in the Claude Managed Agents API (beta) depend on the kind of tool. The agent toolset and custom tools start at `always_allow`, which runs calls without a check, while MCP toolsets start at `always_ask`, which holds each call for your approval. Amazon Bedrock is different: an agent toolset or MCP toolset sent with no policy gets `auto`, where the server decides, or `always_ask` where `auto` isn't available.